Sessions that belonged to no project started appearing next to project sessions in Claude Desktop's Code tab on 2026-06-16, with an Environment filter that allowed several selections. The tab that held them, formerly called "Projects", was renamed "All sessions" in v1.13576.0. Text outside the visible part of a conversation also became searchable in that version, because find-in-page was extended to cover the whole session transcript.